**They're numeric IDs, so the Terraform variables should be numbers, I assume?** I'm declaring `github_repository_id` and `github_repository_owner_id` for the Anthropic provider's CI identity example. And `gh` gave me two numbers with no labels.

Declare and set both variables as strings, even though the values they hold are numeric GitHub IDs. The example's `anthropic_federation_rule` uses them as the `repository_id` and `repository_owner_id` claims that a GitHub Actions token must match. This command finds both values:

```
gh api repos/example-org/research-agents --jq '.id, .owner.id'
```

Replace `example-org/research-agents` with your repository's full name. The order of the output tells the numbers apart: the repository's ID prints first and goes in `github_repository_id`, and the owner's ID prints second and goes in `github_repository_owner_id`.